**Q: I assumed `Mail.ReadWrite` covered everything in Outlook, including inbox rules, out-of-office replies and meeting invites. Am I wrong?**

Yes, the Claude for Government Microsoft 365 connector splits those jobs across three write permissions.

- `Mail.ReadWrite` handles messages: Claude can create, edit, and delete drafts; trash, restore, and delete messages; mark messages read or unread; and apply and remove categories on messages.
- `MailboxSettings.ReadWrite` lets Claude create and delete the member's mail rules, manage categories, and configure automatic replies.
- `Calendars.ReadWrite` lets Claude create, update, delete, and respond to calendar events.

An administrator selects each one under **Access** on the **Microsoft 365** card of the Config page and approves it on the Microsoft Entra app registration. Claude Desktop offers a write action only when its permission is selected on that card.